Anyone who has already started a Claude Managed Agents (beta) session with `sessions.create` knows how to identify the agent and the environment for a cron-scheduled deployment, because the shapes carry over unchanged. A scheduled deployment must say which agent runs and which environment it runs in, so neither value is optional at creation. The two required fields are named `agent` and `environment_id`.